# Questions and Answers About the /explore-data Skill

*What is `/explore-data`?*
It is a skill in the data plugin of Anthropic's knowledge-work-plugins GitHub repository that profiles a table or file.

*What happens with no warehouse connection and no file?*
Claude is instructed to ask for a table name, with the user's warehouse connected, or for a file upload. A user who describes a table schema is to receive guidance on what profiling queries to run.

*What does it try to learn about the table as a whole?*
Before analysis, it asks for the number of rows and columns, the grain (one row per what), the primary key and whether that key is unique, the time of the last update, and how far back the data extends.

*Which table-level figures go in the profile?*
The profile reports the total row count, the column count with a breakdown by type, the date range given by the min and max of date columns, and the approximate table size if metadata supplies it.

*How is the profile laid out?*
It is presented as a clean summary table grouped by column type: dimensions, metrics, dates and IDs.

*Which statistics describe a numeric column?*
For metrics, the skill lists:

```
min, max, mean, median (p50)
standard deviation
percentiles: p1, p5, p25, p75, p95, p99
zero count
negative count (if unexpected)
```

*How many missing values are too many?*
The null-rate flag has two levels. A column with more than 5% nulls is marked as a warning, and one with more than 20% nulls is marked as an alert.